For a tabletop role-playing companion, the Go backend calls Claude twice per scene: once to show narration word by word and once more to get a finished copy for the campaign log. That duplication is unnecessary.

The Anthropic Go SDK can do both jobs in one streaming loop against the Claude API. An empty `anthropic.Message{}` collects every event through `Accumulate`, while text fragments (`anthropic.TextDelta`) are printed on arrival:

```go
stream := client.Messages.NewStreaming(context.TODO(), params)

message := anthropic.Message{}
for stream.Next() {
	event := stream.Current()
	if err := message.Accumulate(event); err != nil {
		panic(err)
	}
	switch ev := event.AsAny().(type) {
	case anthropic.ContentBlockDeltaEvent:
		switch delta := ev.Delta.AsAny().(type) {
		case anthropic.TextDelta:
			print(delta.Text)
		}
	}
}
if stream.Err() != nil {
	panic(stream.Err())
}
```

`params` is an `anthropic.MessageNewParams` value. Two errors need attention: the one from `Accumulate` on each pass, and `stream.Err()` once the loop ends. After both checks, `message` is the copy to log.